Hannah saw `✔ Validation passed` in her terminal and told her team that their plugin was ready for Anthropic's directory. A teammate then noticed that the folder has no `LICENSE` file and `plugin.json` has no `license` field, and asked why nothing had complained.

The Claude Code command `claude plugin validate` checks a plugin only for syntax and schema errors. The directory's own checks, such as the README, license, and name checks, don't run in that command, so a local pass says nothing about them.

To run them, Hannah opens the developer portal at claude.ai/directory/manage and uses the **Validate** button, which runs every validation check. The missing license matters there: the directory requires a `LICENSE` file in the plugin folder or `license` in `plugin.json`, and validation blocks a plugin that has neither.